**Failed attestation, automatic control, check now passing. The clear prompt lacks the "couldn't be loaded" line I expected. Why?**

You've hit a special case on the Security posture page in claude.ai. It applies when three things are true: the attestation's value is Accepted risk or Failed, it is on an automatic control, and a note on it says it is not in effect because the control's check passes.

Under those conditions, the clear confirmation does not depend on which refusal message you got. It states that any comment saved with the attestation will be deleted and that clearing cannot be undone. The sentence "Clearing also deletes any comment that couldn't be loaded" is not added. For an accepted risk, the confirmation uses "reason" in place of "comment."

The missing sentence doesn't protect anything: clearing still deletes a comment you cannot see.